**Don't I need to clone my agent for every customer so that each one gets separate memory? That would be hundreds of agent configs.**

You don't. In Claude Managed Agents, a memory store (public beta; text documents that persist across sessions) is attached to a session through `resources[]` when that session is created. One agent config can therefore serve everybody: create one store per end-user, team or project, and pick the matching store each time you start a session. In Python:

```python
session = client.beta.sessions.create(
    agent=agent.id,  # same agent for every customer
    environment_id=environment.id,
    resources=[{"type": "memory_store", "memory_store_id": customer_store.id}],
)
```

Look up the customer's store before this call, since a store can't be added to a session that already exists.